To work like everything else in Anthropic's Small Business plugin, a newly built skill needs the same folder shape as the others. It sits in `skills/<name>/` and must contain a `SKILL.md` holding frontmatter and numbered steps. An optional `reference/` folder may hold `<topic>.md` files, which load on demand. A `tests/` folder is left out: the plugin uses none, so linking to a missing one breaks the reference. These rules come from the build-agent skill's authoring reference, `small-business/skills/build-agent/reference/skill_authoring.md`, in the anthropics/knowledge-work-plugins repository on GitHub.